# `cmek` and `storage` Compared: The Two Google-Managed Data Controls

In the beta Claude API, a user profile's Google-managed data controls apply to Claude on Google Cloud's Agent Platform. The two controls, `cmek` and `storage`, have parallel types, but they place different duties on the customer once a region retires a resource.

| | `cmek` | `storage` |
|---|---|---|
| Meaning | Customer-managed encryption key | Customer-owned storage |
| Control type | `BetaGoogleManagedCMEKControl` | `BetaGoogleManagedStorageControl` |
| Its variants | `BetaGoogleManagedCMEKDisabled`, `BetaGoogleManagedCMEKEnabled` | `BetaGoogleManagedStorageDisabled`, `BetaGoogleManagedStorageEnabled` |
| Type that sets it | `BetaGoogleManagedCMEKControlParams` | `BetaGoogleManagedStorageControlParams` |
| Its variants | `BetaGoogleManagedCMEKDisabledParams`, `BetaGoogleManagedCMEKEnabledParams` | `BetaGoogleManagedStorageDisabledParams`, `BetaGoogleManagedStorageEnabledParams` |
| Retired resource | `BetaGoogleManagedRetiredKey` | `BetaGoogleManagedRetiredBucket` |

**Where they match.** Each control is either disabled or enabled, and each is set with parameters that likewise come in a disabled and an enabled form. In all four unions, the `type` field is the discriminator, the field that identifies which variant an object is.

**Where they differ.** Both retired-resource types carry an `expires_at` time, and the customer has an obligation that lasts until then. For a key that a region has retired, the obligation is to keep the key usable. For a bucket that a region has retired, the obligation has two parts: the customer keeps the bucket, and also Anthropic's access to it, as they were when the bucket passed verification. A retired bucket whose access settings have been changed from that verified state before `expires_at` does not meet the requirement, even if the bucket still exists.